**`permission_mode='acceptEdits'` with `allowed_tools` (Claude Agent SDK for Python)**

`permission_mode='acceptEdits'` auto-accepts file edits. Paired with `allowed_tools=["Read", "Write", "Bash"]` in `ClaudeAgentOptions`, it gives a configuration where those three Claude Code tools are auto-approved as well. The list only grants approval, and tools missing from it are not removed from Claude's toolset.

```python
options = ClaudeAgentOptions(
    allowed_tools=["Read", "Write", "Bash"],  # auto-approve these tools
    permission_mode='acceptEdits'  # auto-accept file edits
)
```